**plugin-dev: license and skill loading**

The plugin-dev plugin, titled the Plugin Development Toolkit, is a Claude Code plugin with seven skills for developing other plugins. It is released under the MIT License, and its README points to the repository for the license details. According to the same README, the skills load automatically when the user asks relevant questions about building plugins.